**We're EFS-eligible but not ready to run our own storage. Is there a middle option, and can I describe it as ZDR?**

The middle option is Enterprise Data Controls, a set of features for workspaces that are eligible for Enterprise Frontier Safeguards (EFS, in beta) but stay on Anthropic-managed storage. It lets you encrypt with a customer-managed key (CMEK) from your own key management service. On Claude Platform, you can also turn off Anthropic Human Review, the review of monitoring findings by a small Anthropic team.

Don't call it Zero Data Retention (ZDR), and don't call it EFS. Anthropic continues to store your Sealed Safety Data, the encrypted prompts, responses, and model reasoning, so the setup is neither.